**Q: We just added an ECDSA host key for the Claude Desktop older-servers change (Claude for Government or 3P). Now the SSH check warns `REMOTE HOST IDENTIFICATION HAS CHANGED`. How do I clear it safely?**

On the server itself, not over that connection, get the fingerprint of the key type that the warning names. For ECDSA on Linux or macOS:

```bash
ssh-keygen -lf /etc/ssh/ssh_host_ecdsa_key.pub
```

If it doesn't match the warning, stop and contact your security team. If it matches, remove the saved key on your computer, using the host name the warning shows:

```bash
ssh-keygen -R git.example.com
# for a port other than 22
ssh-keygen -R "[git.example.com]:2222"
```

Then rerun the check, and trust the server only if the prompt shows the same fingerprint:

```bash
ssh -o "KexAlgorithms=-diffie-hellman-*,mlkem*,sntrup*" -o "HostKeyAlgorithms=-ssh-dss*,ssh-rsa*" -p 22 git.example.com
```